**If I keep Claude's thinking hidden, I don't pay for it, right?**

You do pay for it. On the Claude API, all thinking (the reasoning Claude works through ahead of its answer) is billed as output tokens, and visibility has no effect on that. A response whose thinking blocks come back with empty text is charged for the reasoning just like one that requested `"display": "summarized"` in the `thinking` parameter.

Hiding the text is therefore no way to save money. If routine requests cost more than they should, lower effort, the setting that controls how readily and how deeply Claude thinks.